An interior-design assistant has a slider with two positions, "quick ideas" and "full study." The developer implemented it by swapping between two opening prompts, so every move of the slider changes the very start of the request and breaks the cached prefix, the unchanged beginning of the conversation that caching relies on.

Claude Platform's orchestration mode example avoids the swap. Its top-level `system` field holds one fixed text for the whole session:

```python
SYSTEM_PROMPT = (
    "You are a helpful general-purpose agent. Answer the user's request directly."
)
```

Turning the thorough, multiagent mode on or off is done with mid-conversation system messages, one announcing that the mode is on and another that it is off. Since `system` is never edited, the cached prefix stays intact through any toggle.

One check comes before adopting the design: the app's model and platform must both support mid-conversation system messages.